A developer's code-review tool shows a blank panel until the agent's whole reply lands at once. She wants the text to fill in as it is written.

By default, Claude Managed Agents (beta) emits `agent.message` only after the model request completes. Event deltas add a live preview, and each stream connection opts in separately. In the Python SDK, she passes `event_deltas` when opening the session-level stream, then sends the `user.message` inside the `with` block. The order matters because a connection opened after a model request started gets no deltas for that in-flight event.

```python
with client.beta.sessions.events.stream(
    session.id, event_deltas=["agent.message"]
) as stream:
    client.beta.sessions.events.send(
        session.id,
        events=[
            {
                "type": "user.message",
                "content": [
                    {"type": "text", "text": "Summarize the open changes."}
                ],
            },
        ],
    )
    for event in stream:
        print(event.type)
```

The stream now includes `event_start` and `event_delta` events alongside the buffered ones.